One forgotten field vanishes from a Claude API request, while another arrives as zero and may lead to a response with no output. Both slips get past the Anthropic Go SDK, which performs no check on required body or query fields. The vanishing one is `Model`, since string enums carry `omitzero` and are dropped when unset. The zero is `MaxTokens`, and the API can accept it. Set both on `MessageNewParams`:

```go
anthropic.MessageNewParams{
	Model:     anthropic.ModelClaudeOpus5_6,
	MaxTokens: 1024,
	Messages:  messages,
}
```